**Get Token Usage By Dimension and Get Cost By Dimension (Claude API)**

Get Token Usage By Dimension and Get Cost By Dimension are a pair of organization analytics endpoints in the beta Claude API reference. Both cover a date range and break their results out by dimension. What they measure differs: the first returns token usage, and the second returns cost, expressed in USD.

```
GET /v1/organizations/analytics/usage
GET /v1/organizations/analytics/cost
```